OAuth enters Anthropic's guidance on authless MCP servers at one specific point. The abuse-protection reference of the `build-mcp-app` skill, in the `mcp-server-dev` plugin, says: "If true per-user limits matter, that's the trigger to add OAuth." An authless server has no token and no session ID, and all claude.ai web users arrive from Anthropic's shared IP ranges, so the server cannot limit those users one by one.